A middle school math teacher has started pasting quiz scores into an AI tool but has no clear sense of where to draw the line, and she wants structured guidance written for teachers. The Claude Academy course AI Fluency for K-12 Educators has a lesson on ethics and responsible AI use that fits this need. It teaches educators to apply two practices to decisions about student data: Delegation, which is deciding what is worth handing to AI in the first place, and Diligence, which is verifying, attributing and owning the final product. The lesson also asks educators to reflect on their values, identify the ethical concerns that matter most to them, and draft personal ethical commitments for AI use. Its 10-minute video follows Ms. Okafor, a 7th grade science teacher, as she uses AI to work with data and improve her instruction.